The sync loop for Claude Tag settings, which control Claude in Slack, has three steps in the Claude Tag API (beta, Claude Enterprise organizations only). First, find every channel by Slack's own IDs and set up any that is missing. Second, compare each channel's stored values with the repository's configuration. Third, send the settings that differ and clear those that the configuration doesn't declare. The third step has two exceptions: the reply mode, which sets how Claude takes part in a channel, and a restricted runner pool, an environment that only some members may use. A run can end running sessions or let Claude answer where it didn't before.